**Q: I searched the Claude Compliance API activity types for "repository added" under Claude Security and found nothing by that name. Is adding a repo to a scan project tracked?**

It is tracked, under the word "asset". The activity type is `claude_security_scan_project_asset_added`, object `ClaudeSecurityScanProjectAssetAdded`, and it records that a repository was added to a Claude Security scan project.

```
GET /v1/compliance/activities?activity_types[]=claude_security_scan_project_asset_added
```

In each event, `actor` identifies who added the repository and `asset_id` is the repository's asset ID, such as "asst_...". The `scan_project_id` field, such as "spj_...", is the scan project the repository was added to, and the event also includes `workspace_id`.